`anthropic_beta_tunnel_certificates` is a data source in the Anthropic Terraform provider, which manages an Anthropic organization and Claude Managed Agents resources as code. It lists the certificates registered against one tunnel. The results come back in `items`, a read-only attribute list with one entry per certificate. The provider is public beta pre-release software, and Anthropic warns that breaking changes may require updates to a configuration.

```hcl
data "anthropic_beta_tunnel_certificates" "example" {
  tunnel_id = "tnl_..."
}
```